**A stuck job outlives any single wait**

Suppose a job hangs while an application uses async tools on the Claude Messages API. The tool entry allows 600 seconds per wait and Claude asks for 120, so the application holds for at most 120, the lower number. That ends this wait only: Claude can call `wait` once more, and the job is still stuck. Giving up means ending the hung call early. The 120 came from `timeout_seconds` and the 600 from `max_wait_seconds`. Without either one a wait is unlimited, which is a reason to consider your own cap.